**Knowing what to cover on each workshop slide**

Leading an AI Fluency session for pK-12 educators with confidence is easier when the presenter knows which points matter on a slide and how to set up its activity. That information is provided for every slide of the workshop deck. It is found in the facilitator guide, one of the three pieces of the AI Fluency for pK-12 Train the Trainer kit on Claude Academy.